`api.anthropic.com` is the wrong destination for graceful stop requests during an upgrade of self-hosted Claude Managed Agents. If you run workers outside the sandbox chart on Kubernetes, or outside the stack on Docker Compose, stop each of their sessions gracefully and send those requests to your own server. Move to the next upgrade step only when no work item is `stopping`.